# Comparing reported results: AIG, IG Group and Moody's

Anthropic's guide "Claude for the financial industry" gives numbers for three firms. The numbers measure different things and come with different conditions, so they cannot be ranked on one scale.

| Firm | Work measured | Reported result | Whose claim, and scope |
|---|---|---|---|
| AIG | Underwriting review timelines | Compressed by more than 5x | Anthropic's guide; early rollouts |
| AIG | Data accuracy | 75% to over 90% | Anthropic's guide |
| IG Group | AI-assisted analytics and query handling | 70 hours saved a week | Anthropic's guide; analytics function alone |
| IG Group | Return on investment (ROI) | Full ROI within the first three months | Olga Pirog |
| IG Group | Productivity | Up by 100% | Olga Pirog; some use cases |
| Moody's | Credit memo preparation | 40 hours to 2 minutes | Anthropic's guide |

AIG's two figures describe Claude used inside underwriting, one for speed and one for accuracy.

For IG Group, a global online trading and financial services firm, the weekly saving belongs to one function within a wider streamlining of internal processes across teams. The ROI and productivity figures come from Olga Pirog, the firm's Global Head of Data and AI Transformation. She attributed the three-month return to productivity improvements, speed-to-market gains and agency cost reductions, and she limited the 100% increase to some use cases.

The Moody's result is credited to the firm's own credit analysis and compliance agents. Those agents are powered by what Moody's calls connected intelligence, which covers 600M+ entities, 2 billion ownership links and cross-domain risk data.